A developer looking for a POST that adds a scheduler to a Zoom user will find none in the Users API inventory of the Zoom plugin in anthropics/knowledge-work-plugins. Only GET and DELETE appear for `/users/{userId}/schedulers`, plus DELETE for one scheduler at `/users/{userId}/schedulers/{schedulerId}`. Adding is available for assistants: `/users/{userId}/assistants` accepts POST (`userAssistantCreate`) along with GET to list and DELETE to remove them, and DELETE `/users/{userId}/assistants/{assistantId}` removes a single assistant.